A freelance programmer is adding a "back to everyone" button to a workshop app. The facilitator mentions that on some days she wants participants to stay in their small groups, and the programmer wonders how the button should behave then.

With the Zoom Windows Meeting SDK, a participant leaves a breakout room by calling `LeaveBo()` on `IBOAttendee`, the interface for the Attendee role. The host can disable returning to the main session, however. For that reason the Zoom plugin's breakout rooms example calls `IsCanReturnMainSession()` first. When the check is false, it prints a message and returns without trying to leave.

```cpp
void LeaveBreakoutRoom(IBOAttendee* attendee) {
    if (!attendee) return;
    if (!attendee->IsCanReturnMainSession()) {
        std::cerr << "[BO] Cannot return to main session (disabled by host)" << std::endl;
        return;
    }
    bool success = attendee->LeaveBo();
    std::cout << "[BO] Leave room: " << (success ? "OK" : "FAILED") << std::endl;
}
```